**Approval gates in the breakdown-diagnosis skill**

Claude for Manufacturing is a plugin in Anthropic's GitHub repository anthropics/claude-plugins-official. Its breakdown-diagnosis skill ranks the likely causes of a machine failure, and everything it produces is a draft for a technician or maintenance planner to apply. The skill instructs Claude to write nothing back to any system of record and never to update a maintenance ticket automatically.

The design starts from an assumption about connectors. A CMMS (computerized maintenance management system) holds assets, work orders and maintenance plans, and the skill does not assume that a CMMS connector can write. It notes that the write scope of Limble, its worked example, is not confirmed in Limble's public setup guide. The skill is therefore built for read-only access and treats write access as an upgrade rather than an assumption.

A request to close out or update a ticket still gets useful work. Claude is told to say that it never writes to a system of record, and also to say so when no CMMS connector is live. It then writes the close-out note itself as a labelled draft: what was found, what was done and what to watch, in the words a technician would put in the close-out field. Telling the user to paste a note without supplying one only hands the work back, and Claude must never offer to close the ticket later.

Two further gates concern ownership. The proposed change to preventive maintenance (PM) is a draft for the planner, who owns that schedule. The diagnosis remains advisory until a technician confirms it, and the downtime record states that status explicitly, so the production report cannot present an unconfirmed cause as established.